Renewing market stall permits means clicking through a city web portal, so a developer lets Claude drive a browser. In one turn Claude asks to open a dropdown, pick a date and press submit. The dropdown fails to open, yet the developer's generic executor carries on and submits an incomplete form.

A Claude turn containing several member tool calls (the individual calls belonging to the tool) of the browser use tool or the computer use tool is a batch action. These tools are stricter than ordinary parallel tool use in the Claude API, where the developer picks the order. A batch must run sequentially in the order the calls appear, and execution stops at the first failure.

The date and submit calls are skipped but still answered, using the exact text that each tool defines for skipped calls, not home-made wording.